**A code reviewer flagged my Claude schema class in Java with "needs `static`". It's nested and it only holds four fields. Is the reviewer right?**

Yes. For structured outputs, where the Claude Java SDK derives a JSON schema from a class passed to `outputConfig()`, that class should be declared in one of two ways: at the top level, or as a `static` nested class. A nested class without `static` is neither, so it needs the keyword:

```java
static class ContactInfo {
    public String name;
    public String email;
    public String plan_interest;
    public boolean demo_requested;
}
```

If you would prefer not to nest it, move `ContactInfo` out and make it a top-level class. In both cases the request builder call stays the same: `.outputConfig(ContactInfo.class)` on `MessageCreateParams.builder()`.